Some tasks are done through a screen: clicking through a web app, typing into a graphical interface, or working with another visual interface. On the Claude API, Claude does this by capturing screenshots and sending mouse and keyboard commands. The tool that gives Claude this ability is computer use. A developer may run the environment directly, which is self-hosting, or rely on an environment that Anthropic hosts.